Signed in to GitHub, an engineer at a furniture retailer can browse the team's private plugin repository, yet the Claude Enterprise pre-import check reports it as not found. The cause is the Plugins API endpoint she chose. `validate_repository` reads anonymously and handles only public repositories on github.com, so a private one comes back as not found. Validation may also say that a GitHub sign-in is needed, under the report code `marketplace_repo_sign_in_required`.

For a private repository, or one on a host other than GitHub, zip the marketplace directory (the plugin collection's folder) and upload it to `validate_archive`. With the Python SDK and an Enterprise Admin API key holding `read:plugins` or `write:plugins`:

```python
import anthropic

client = anthropic.Anthropic()

with open("marketplace.zip", "rb") as archive:
    report = client.organization.plugin_marketplaces.validate_archive(archive=archive)

print(report.valid)
```

The response is the same report that `validate_repository` returns.